**MCP payloads stay encrypted even under full inspection, so letting our forward proxy inspect every connection of a Claude Enterprise MCP tunnel costs nothing. Correct?**

The payload part is right, but the conclusion isn't. "Inspect all connections" exposes both the setup token and the connect token to the forward proxy, so use it only if you trust the proxy with both.

It also carries two trade-offs. The forward proxy needs WebSocket settings. And once the tunnel client's image trusts the proxy's certificate authority (CA), the proxy can send requests of its own to your MCP servers, even though it can't read the MCP requests and responses passing through. For that reason, require OAuth on each MCP server when you choose this mode.